Some devices running Claude Desktop on 3P have no Claude Code managed settings at all, yet an administrator may still want users' own hooks (actions that run at set points in a session) turned off there. From version 20.24353.0 onward, Claude Desktop's configuration can do this without a managed settings file. The cost is that every plugin's hooks stop along with the users' hooks. The setting is Claude Desktop's own `allowManagedHooksOnly` key, set to `true`.